Keeping REPL state, or letting sandboxed code call the request's other tools (programmatic tool calling), goes beyond what `code_execution_20250825` offers on the Claude API. Both abilities begin with `code_execution_20260120` and continue in later versions. In a Python SDK request, the tool entry looks like this:

```python
tools=[{"type": "code_execution_20260120", "name": "code_execution"}]
```

The model matters too. Sending this entry to Claude Haiku 4.5 is accepted, yet it adds neither ability, and the tool acts as `code_execution_20250825` would.